Inside `run_tools()`, the Python helper from the Claude Academy course on Claude with Amazon Bedrock, each tool is executed by calling `run_tool` within a try block. When the call succeeds, the helper serializes the output with `json.dumps` and places it in the `toolResult`, the part that reports a tool's outcome to Claude. When the call fails, the error text goes into the `toolResult` instead. Both paths end in the JSON structure that Claude expects.